**Q: I'm looking at a row in the TRES Finance Reconciliation Gaps dashboard and some numbers are colorful, some are faded, and one cell is just a dash. How should I read that?**

The styling in the tres-recon-gaps dashboard (TRES Finance plugin for Claude Code) depends on the column. Fiat gap and Token gap values are signed and colored blue or red, with blue for a positive gap and red for a negative one. The On-chain and Calculated balances are dim and carry no sign. Pending txs shows an amber badge when the count is greater than 0 and "—" otherwise. In the Wallet column, the name sits on top with the short address below. Clicking the address copies it to the clipboard and shows a toast notification.